Adding a Linux user to the `audio` group, followed by logging out and logging back in, is a repair step for PulseAudio setups that serve the Zoom Video SDK. The command is:

```bash
sudo usermod -aG audio $USER
```

The Zoom plugin for Claude (anthropics/knowledge-work-plugins repository) gives this in its video-sdk skill as the answer to the common issue titled "Permission denied".